**Signed MCP tunnel releases**

Anthropic's release workflow signs three artifacts for the Claude Enterprise MCP tunnel: the Helm chart, the `tunnel-gateway` image (the proxy), and the `tunnel-client` image. Helm, Argo CD, and Docker don't check these signatures. The engineer therefore checks them separately with cosign 3 or later, and repeats the check before each install and before each upgrade of the tunnel stack.